**Is there only a permanent way to pull a plugin from members during a review?**

*Our security job on the Claude Enterprise Plugins API flagged something. I want it away from members while we look, but I assumed that's a one-way move.*

Not necessarily. There are two options for taking a plugin away from members while you review it. One is reversible and applies to organization-owned plugins. The other is permanent.

Ownership tells you whether the reversible option is meant for this plugin, so check its `owner` field first. An organization-owned plugin shows `{"type": "organization"}`, while a plugin in a member's personal marketplace shows `{"type": "user", "user_id": "user_..."}`.